The `fallbacks` entry is the place to fix an effort or thinking setting that the fallback answer ignored. In server-side fallback, the Claude API beta that retries a refused request on another model, set the field on the entry for that fallback model. One caution applies: a value the fallback model doesn't support drops to that model's default, and the API returns no error about it.